Claude's chat preview of a spreadsheet it created shows only the basic data structure. It gives a sense of the content, while the actual file holds all the functionality. Formatting, typography, frozen headers, clickable filters on each column and small trend charts appear only after the user downloads the file and opens it. A dashboard that looks plain in the preview should therefore be checked in the opened file.